**Which model IDs can I use on Claude Models on Google Cloud (Anthropic managed)?**

The offering covers five model families, under the same IDs that the Claude API uses:

- **Claude Fable:** `claude-fable-5-2`, `claude-fable-5-1`, `claude-fable-5`
- **Claude Mythos (limited availability):** `claude-mythos-5-2`, `claude-mythos-5-1`, `claude-mythos-5`
- **Claude Opus:** `claude-opus-5-6`, `claude-opus-5-5`, `claude-opus-5`, `claude-opus-4-8`, `claude-opus-4-7`, `claude-opus-4-6`, and the deprecated `claude-opus-4-5-20251101`
- **Claude Sonnet:** `claude-sonnet-5-6`, `claude-sonnet-5-5`, `claude-sonnet-5`, `claude-sonnet-4-6`
- **Claude Haiku:** `claude-haiku-5-5`, `claude-haiku-4-5-20251001`

Only two of these IDs end in a date: Claude Opus 4.5 and Claude Haiku 4.5. Claude Opus 4.5 is the only one marked deprecated, and all three Claude Mythos versions (5.2, 5.1 and 5) have limited availability. Requesting a model that your Anthropic organization can't access returns a 404 `not_found_error`.